**I've copied our Azure subscription ID. Is that all Anthropic's link form asks for?**

You need one more value. When you select Microsoft Azure in Anthropic's Verification Portal, where cloud accounts get linked to an Anthropic organization, you enter both the subscription ID and the directory (tenant) ID. Have the pair ready before you click **Link account**.

Check the subscription itself too. A Claude model has to be deployed in Microsoft Foundry in that subscription already, so take care of the deployment before you start the link. One exception applies: if your own customers use Claude through your product on Claude in Microsoft Foundry, don't link the subscription yourself, because your Anthropic account team links your Foundry organization instead.